Subsidiaries and government agencies each need an individual lookup when you work out which of your customers ("end customers") can get zero data retention (ZDR) on Claude Platform. Don't carry a result over from a parent to a related entity; only Anthropic's written confirmation allows that. This check of one legal entity at a time is among the rules for matching end customers against Anthropic's ZDR eligibility list.